**`NO_COLOR=1`**

`NO_COLOR=1` is the environment setting that fixes garbled color output in Anthropic's Python Agent SDK workshop (anthropics/agent-sdk-workshop). It is needed when literals such as `\033[96m` appear in the output, which happens if the terminal does not support ANSI colors or if output is being piped to a file. Set it before running the command:

```bash
NO_COLOR=1 ./workshop demo
```